To build a history screen for a property management company, Oluwaseun needs to look up the times its deployments were executed. In his Go editor he looks for something nested under the deployments service and finds nothing that reads them.

The Anthropic Go SDK keeps these records, called deployment runs, in a separate beta service named `client.Beta.DeploymentRuns`. It has only two methods, `Get` and `List`:

```go
var getParams anthropic.BetaDeploymentRunGetParams
run, err := client.Beta.DeploymentRuns.Get(ctx, deploymentRunID, getParams)

var listParams anthropic.BetaDeploymentRunListParams
page, err := client.Beta.DeploymentRuns.List(ctx, listParams)
```

`Get` calls GET /v1/deployment_runs/{deployment_run_id} and returns `*anthropic.BetaManagedAgentsDeploymentRun`. `List` takes no positional ID, calls GET /v1/deployment_runs and returns `*pagination.PageCursor[anthropic.BetaManagedAgentsDeploymentRun]`. Starting a run is not part of this service; that is done with `client.Beta.Deployments.Run`.